**Q: If I restart the tool runner every time a Claude turn pauses, couldn't that go on forever?**

Not if the restart loop has a limit. The Claude API can pause a very long turn with `stop_reason == "pause_turn"`, and as of November 22, 2025, when the Claude Cookbook zoom-tool notebook was published, the Python SDK's beta tool runner did not yet resume these itself. The notebook wraps the runner in `for _reentry in range(5):`, so re-entries are bounded just as `max_iterations` bounds the tool loop. In outline:

```python
for _reentry in range(5):
    runner = client.beta.messages.tool_runner(
        model=model, max_tokens=8192, tools=[zoom],
        messages=messages, max_iterations=20,
    )
    for message in runner:
        ...  # inspect tool calls
    final = runner.until_done()
    if final.stop_reason != "pause_turn":
        break
    # paused: rebuild messages from the transcript so far
```

Any other stop reason breaks out of the loop.